**Can someone attach a Bundle by hand while Claude Tag is read-only?**

*We're pretty careful about which repos Claude gets, and I'm curious whether a teammate could just hook up another Bundle in the UI after we enable read-only mode. Could they unhook one?*

Neither works. A Claude Tag Bundle gives Claude access to things such as repositories, and with Claude Tag read-only mode on, claude.ai and Slack refuse a person's attempt to attach one or detach one. Since repository access is your concern, know the boundary: the mode still lets people edit what a Bundle holds, so it doesn't freeze access completely. Read-only mode is meant for setups managed through the Claude Tag API, a beta available to Claude Enterprise organizations only.